Opening a full queue at the start of a shift, an analyst wishes someone had already sorted it and marked what deserves attention first. At Anthropic, CLUE Triage does that job. It is part of CLUE (Claude Looks Up Evidence), the detection and response platform built by Anthropic's Detection Platform Engineering team, and it performs first-pass triage before a human analyst ever sees an alert. Claude uses tools to enrich each alert with context from Anthropic's systems, including Slack messages, internal documentation, code repositories and data warehouses. CLUE Triage then assigns a disposition, a verdict on what the alert is: false positive, true positive, malicious, or expected behavior. Each alert also receives a confidence score, so that analysts know where to focus their attention.